**What a successful Claude login looks like after correcting Okta email mappings**

Landing straight in the organization's workspace with no error is the sign that an affected person's Okta SSO login now reaches their Claude seat. Have them clear their claude.ai browser cookies before the attempt. An admin should also compare provisioning log emails for a sample of people against the email format SSO sends. Continued failure suggests leftover rogue free organizations or wrong-email seats, called ghost accounts. These checks verify the fix for an Okta SSO/SCIM email mismatch in Enterprise plans and Console organizations.